**Planning guide: keeping Claude usage history beyond the analytics window**

The beta Usage and Cost Analytics endpoints (`GET /v1/organizations/analytics/usage` and `/cost`) have a moving horizon. A request must start on or after 2026-01-01 and within the last 456 days, so from early April 2027 the first days of 2026 begin to fall out of reach. Whether that calls for your own archive depends on the platform.

**Claude Console.** Both legacy Admin API reports, `GET /v1/organizations/usage_report/messages` and `GET /v1/organizations/cost_report`, are available and have no date floor. They cover older dates.

**Claude Models on Google Cloud (Anthropic managed).** Only the legacy usage report is offered, so cost history is what to save. Call `/cost` at the organization-level base URL with the `costAnalytics.list` permission. `/usage` takes `usageAnalytics.list`.

**Claude Platform on AWS.** Neither legacy report exists, so archive usage and cost alike.

**Claude Enterprise.** Its own legacy reports (`usage_report`, `cost_report`, `user_usage_report` and `user_cost_report` under `/v1/organizations/analytics/`) are bound by the same earliest date and the same 456 days, and share the 4-to-24-hour data delay. They extend nothing.

**Writing the archive job.** An SDK or the `ant` CLI attaches the beta header and retrieves further pages automatically, via `auto_paging_each` in Ruby and `pagingEachItem()` in PHP. The iterator can still fail with HTTP 410 if a data refresh expires its cursor partway through. The read then restarts at the first page, so write a period to the archive only after its iteration has finished.